The `admin` feature of the Anthropic Rust SDK switches on its Admin API methods. Those are the methods you call to set up customer-owned storage on Google Cloud Storage, the part of Claude Platform's Enterprise Frontier Safeguards beta that keeps a workspace's Sealed Safety Data in your own bucket. Requests made with them need an access token with the `org:admin` scope. Enable the feature with Cargo:

```bash
cargo add anthropic --features admin
```